**Changing what a Claude Tag routine does**

Claude Tag routines are standing jobs that Claude performs for a Slack channel. Changing the work a routine does takes two steps. First, ask Claude to stop the existing routine. Second, set up a replacement that describes the new work, and do so from the channel where the results should post. This differs from rescheduling or pausing, where one message naming the routine and the change is enough.